Ravi, a platform engineer, says his team is already covered: something checks the code while Claude writes it, and something else looks at pull requests. A colleague asks who is examining the five years of code written before either tool arrived.

Claude Code has three separate tools here:

- The **security guidance plugin** reviews code as Claude writes it.
- **Code Review** reviews pull requests.
- The **Claude Security plugin** runs a multi-agent vulnerability scan of a codebase, either the whole repository or a set of changes, and turns chosen findings into patches that the user reviews and applies.

The Claude Security plugin is distinct from the other two, and it is the one that fits the older code. Ravi installs it with `/plugin install claude-security@claude-plugins-official`, then runs `/claude-security` and picks **Scan codebase**.